`/debug` is a skill in the Engineering plugin, which Anthropic publishes in its knowledge-work-plugins repository on GitHub. It runs a structured debugging session meant to find and fix issues systematically. The session moves through four steps in order: reproduce the problem, isolate where it occurs, diagnose the cause, and fix it. The Engineering plugin is designed primarily for Cowork, Anthropic's agentic desktop application, and it also works in Claude Code.